`constraints/vertexai.allowedPartnerModelFeatures` is the organization policy to edit when self-hosted Claude Managed Agents uses Claude Models on Google Cloud (Google managed) as its inference provider and you want risk detection, the feature that flags risky agent sessions. Allow this value in the policy:

```text
publishers/anthropic/models/claude-haiku-5-5:structured_outputs
```

Microsoft Foundry has a different step: if your deployment's name differs from the model ID, map the model ID.